**Q: ToolUniverse plugin for Claude: it's MCP-based, correct?**

Correct. The ToolUniverse bundle in the Claude marketplace exposes ToolUniverse capability via the Model Context Protocol, abbreviated MCP. ToolUniverse itself is an ecosystem for creating AI scientist systems from any large language model, and MCP is the protocol through which this bundle makes that capability available. According to the marketplace listing, exposing ToolUniverse over MCP enables AI assistants to perform complex scientific tasks. The same listing says ToolUniverse integrates more than 600 machine learning models, datasets, APIs, and scientific packages.